**Writing a runbook for deploying an MCP tunnel with Helm, no programmatic access. What's the sequence?**

For the Anthropic Helm chart (MCP tunnels on Claude Platform are in research preview), manual provisioning runs in this order:

1. Create the tunnel in the Claude Console, get its token there, and record the domain from its detail page.
2. Generate a CA and a server certificate with `openssl` (1.1.1 or later).
3. Register `data/ca.crt` in the Console.
4. Create the two Kubernetes Secrets, one for the tunnel token and one for the server certificate and key.
5. Fetch the default `values.yaml` with `helm show values`, then edit it.
6. Render the manifests with `helm template` and review them.
7. Run `helm install`.

The domain comes first because the server certificate's SAN is built from it.